To find the stale items that call for escalation, an accountant needs to know how long each outstanding difference between two sets of records has been open. One scheme labels anything 90+ days old "Stale", anything 61-90 days old "Overdue", anything 31-60 days old "Aging", and anything 0-30 days old "Current". These four buckets come from the aging analysis in the reconciliation skill, part of the finance plugin that Anthropic publishes in its knowledge-work-plugins repository on GitHub.